The Claude Cowork built-in browser, Claude's own browser inside the Claude Desktop app, has a different default on each organization plan. On Team plans it is on by default as it rolls out. On Enterprise plans it is off by default at launch. That Enterprise default changes starting September 10, 2026, when the built-in browser turns on by default unless the organization has turned it off.